**Add RBAC Group Member (Claude organization API)**

`POST /v1/organizations/rbac_groups/{rbac_group_id}/members` is the Add RBAC Group Member endpoint of the Claude platform's organization API. It adds a User to the RBAC Group identified by `rbac_group_id` in a Claude Enterprise tenant. Membership of a group provisioned by an identity provider, meaning a group with source type `"scim"`, cannot be modified via the API.

```
POST /v1/organizations/rbac_groups/{rbac_group_id}/members
```